**Will the conversation still be there on Friday?**

Job seekers use an interview-coaching app in short bursts, often days apart. The product lead asks the developer whether the Claude API offers a way to handle an ongoing conversation, and what happens when someone returns late.

The feature to study is Message Threads, used through the `thread` field, which has its own rules. Threads involve replay. A thread can also be ended, and there are rules for how long one lasts, so the coaching app cannot assume a thread remains usable indefinitely. It needs a plan for the user who comes back after the thread is over.

Three further conditions decide whether Message Threads fit. Some features are unsupported with threads, so the developer should compare them with what the app already uses. Threads also have their own availability terms and their own data retention terms.